Kwame is designing a menu planner for a catering firm, to be shown inside the chat. A planner picks dishes on screen, and Kwame wants the assistant to know about those picks and wants prices refreshed from his Model Context Protocol (MCP) server. He has read that the interface is walled off from the surrounding application and fears it is little more than a picture.

An MCP App, an interactive HTML interface rendered by an MCP host, is isolated but far from mute. Over its connection to the host it can request tool calls, send messages, update the model's context and receive data from the host. The price refresh is a tool call, and the chosen dishes can go to the model as a context update. The app stays isolated from the host, yet it still calls MCP tools through the secure postMessage channel.